**Shouldn't I just fix the easiest thinking-invalidation bug first and work up from there?**

Order the work by turns of reasoning lost. On Claude API models with preserved thinking, such as Claude Sonnet 5.5 and Claude Fable 5.1, the API checks replayed `thinking` blocks against the conversation that produced them, and one edit to an earlier turn invalidates every block after it. A conversation that breaks early therefore loses more blocks than one that breaks late.

Both reach and timing feed the ranking. A cause that breaks every conversation at turn 2 comes ahead of a cause that breaks a tenth of conversations at turn 30. If your easy bug is the rare, late kind, it belongs lower on the list than the early one that hits everybody.